**A conversation about trying Claude Opus 5.6 under Legacy ZDR**

**Priya:** My first Claude API call to Claude Opus 5.6 came back as a 400 `invalid_request_error`: "In order to access this model, your organization or workspace must have data retention enabled." Is my request malformed?

**Tomas:** That message is about our account. Some Claude models require 30-day data retention. We have a legacy zero data retention arrangement, called Legacy ZDR, and the API sends that 400 when the arrangement doesn't cover the model being called. A Claude Mythos model would have given you a 404 `not_found_error` in the same situation.

**Priya:** So I enable 30-day retention on our workspace and the call goes through?

**Tomas:** Calling from a workspace with 30-day retention enabled does let you use the model. The setting isn't limited to one model, though. It covers the requests that workspace makes to every model, so our other traffic there would be retained as well.

**Priya:** What if we'd rather remain on zero data retention?

**Tomas:** We have three things to look at. Enterprise Frontier Safeguards is one, provided that our organization qualifies for it. The second is specific to Claude Opus 5.6: we can check whether the organization can become eligible under Legacy ZDR. The third is to choose a model that carries no retention requirement, and Claude Opus 5.5 is an example.

**Priya:** Then I'll prototype on Claude Opus 5.5 and ask about Legacy ZDR eligibility for Claude Opus 5.6.